**Getting MCP tool results back to Claude**

Data returned by a Model Context Protocol (MCP) tool arrives at your application's server in a `CallToolResult`, the MCP message holding execution results, and at that point Claude hasn't seen it yet. For Claude to write a full answer, for example about which repositories the user has on GitHub, your server places the tool results in a user message and sends them. This second call to Claude is the follow-up request.